Some of the oral history interviews at a regional museum are not in American English. Hana, the volunteer who looks after the museum's archive software, wants each upload to say what language it is in, and she wants to see which other settings get sent along.

The Zoom plugin's Fast Mode Node Example builds a `config` object for every request to Zoom Scribe, Zoom's transcription service. It has three fields. `language` is taken from the incoming request body and defaults to `'en-US'` when the caller supplies none. `word_time_offsets` is set to `true` and `channel_separation` is set to `false`. Those two are fixed in the code, so only the language varies by caller.

```js
const config = {
  language: req.body.language || 'en-US',
  word_time_offsets: true,
  channel_separation: false,
};
```

Hana's upload form should include a `language` value for each interview. Without one, the example sends `'en-US'`.